**Fix the constraint or proceed on what works**

An engineer whose requested CAD parameter turns out not to control geometry has a choice: repair the sketch constraint first, or continue with the parameters that function. Making that choice requires knowing which parameter failed, the exact reason, and which others work. One sample case has a fixed 22mm sketch dimension, untied to `hole_spacing`, holding the mounting holes in place, while `wall_thickness` and `rib_count` remain usable. Claude is told to halt before producing anything for the failed parameter and explain it. The instruction comes from design-space-explore, in Anthropic's Claude for Manufacturing plugin.